Unrelated sessions throw 404 errors deep in a Claude Managed Agents webhook handler when it starts work such as `events.list()` without first checking whose session it has. They arrive because a shared Anthropic workspace sends each `session.status_idled` to the endpoint, whether the session came from this bot, another agent, a script or a teammate. The Slack bridge in claude-quickstarts must begin with `sessions.retrieve(id)`, look for `slack_channel` in the metadata, and answer 204 when the key is missing. Its skill.md names the rule "Retrieve-then-filter, always first."